**`wslInheritsWindowsSettings` and unreadable Windows policy**

`wslInheritsWindowsSettings` turns the Windows policy chain on or off for Claude Code on WSL, but one skip rule ignores its value. On Claude Code v2.1.282 or later, `/etc/claude-code` is skipped when a managed settings file under `C:\Program Files\ClaudeCode\` exists but can't be read. The same happens when the HKLM value is too large to read. Both cases apply with the chain on and with the chain off.